Removing a resource from a Managed Agents session at the command line takes a session ID, a resource ID and an API key, with no JSON payload. The two IDs go in the URL, `-X DELETE` sets the method, and the key follows `Bearer` in the `Authorization` header.

```bash
curl https://api.anthropic.com/v1/sessions/$SESSION_ID/resources/$RESOURCE_ID \
    -X DELETE \
    -H 'anthropic-version: 2026-10-21' \
    -H 'anthropic-beta: managed-agents-2026-04-01' \
    -H "Authorization: Bearer $ANTHROPIC_API_KEY"
```

This curl command invokes Delete Session Resource, a beta endpoint of the Claude API.